`pypdf` is the library that Anthropic's Python legal summarization example uses to extract a PDF's contents as text for Claude. The examples in other languages use these libraries for the same job:

| Language | Library |
| --- | --- |
| TypeScript | `pdf-parse` |
| C# | `PdfPig` |
| Go | `github.com/ledongthuc/pdf` |
| Java | `org.apache.pdfbox:pdfbox` |
| PHP | `smalot/pdfparser` |
| Ruby | `pdf-reader` |
| Rust | `pdf-extract` |